# Change checklist for a split metadata rollout

Use this list when moving OAuth sign-in for a Claude Enterprise MCP tunnel connector to split metadata, the method that publishes a tunnel hostname for Claude and a separate hostname for browsers. It assumes the authorization server already has a tunnel route.

**Before editing**

- List every application that validates `issuer`, since its value becomes the route's tunnel hostname.
- Where tokens carry `issuer`, configure the MCP server to accept the old value and the new one.
- Make any RFC 9207 `iss` value in the post-sign-in redirect identical to the new `issuer`. A mismatch makes Claude refuse the sign-in.

**Pick the authorization server's document**

- The default is `/.well-known/oauth-authorization-server`.
- Use `/.well-known/openid-configuration` when that is all the server publishes.
- For an issuer with a path like `/realms/example`, edit `/.well-known/oauth-authorization-server/realms/example`.

**Assign hostnames by caller**

| Caller | Entries | Hostname |
| --- | --- | --- |
| Claude | `issuer`, token, registration, any revocation or userinfo endpoint | The route's tunnel hostname |
| Browsers | `authorization_endpoint` | One that browsers can reach |
| MCP server | `jwks_uri`, any introspection endpoint | One that the MCP server can reach |

Confirm that `S256` is still listed, as in `"code_challenge_methods_supported": ["S256"]`. Then point `authorization_servers` in the MCP server's `/.well-known/oauth-protected-resource` at the new `issuer`.

**Finish with the connector**

- With no connector yet, ask an Owner to add one with **Tunnel OAuth configuration** off.
- With that setting on, ask an Owner to remove the connector and re-add it with the setting off. Members then connect again.
- In any other case, wait 5 minutes so the next sign-in picks up the new metadata.